**Decision guide: where to start when switching a Claude Team plan to annual billing**

Three questions settle who makes the change from monthly to annual billing on a Claude Team plan and where that person begins.

**Is the Team plan on a monthly subscription?** The switch applies to Team plans that are billed monthly. The Billing settings show a banner confirming the current monthly plan, so that page is a direct way to check.

**Who is making the change?** Owners and Primary Owners of the Team plan can switch it to annual billing. If you hold neither role, bring the request to someone who does.

**Which page should the Owner or Primary Owner use?** There are two starting points, and the button is worded slightly differently on each:

| Starting point | Button to click |
|---|---|
| Billing settings | "Switch to Annual" |
| /upgrade | "Switch to Annual plan" |

The Billing settings suit an Owner who wants to see the banner about the monthly plan before acting. The /upgrade page is the alternative route, and it suits a Primary Owner or Owner who already knows that the plan is monthly. Only one of the two is needed, because both buttons begin the same change from monthly to annual billing. When you describe the steps to a colleague, quote the label that matches the page they have open: the word "plan" ends the label on /upgrade and is absent from the label in the Billing settings.